**Q: Why am I being asked to accept data retention terms while attaching an encryption key? A friend at another company never saw that.**

That prompt is part of the flow for organizations with legacy zero data retention (Legacy ZDR). When such an organization attaches a customer-managed encryption key (CMEK) to a Claude Platform workspace, the Claude Console adds two steps. After choosing the workspace on the Data retention page, you select **Standard data retention**, which makes **Encryption key** appear. After picking the key and clicking **Save**, you click **Accept** on the data retention terms.

CMEK on Claude Platform requires a workspace that retains data. As in any organization, attaching the key can't be undone, and the key can't be removed from the workspace or replaced.